A web agency developer had a habit of starting one Claude Code session on her office machine, connecting to it remotely, and pointing it at whichever client project needed attention. After an update, the session would not leave its original directory. This was intended. Claude Code 2.1.321, dated November 9, 2026, changed Remote Control sessions so that they keep the folder they were started in. A connected client, meaning the remote side that controls the session, could no longer move a session to another folder from that version on. For her workflow, the folder has to be right from the beginning: work on a bakery's site needs a Remote Control session started in that project's folder, and a different project needs a session started in its own folder.